A marketing coordinator has been asking Claude small questions in her team's channel, one at a time. She now wants to hand over the whole quarterly campaign recap and stop feeding it piece by piece.

Claude Tag supports this larger kind of handoff, and it runs in four steps: pick the work, write the request, let Claude work, and review the result. A whole task or an ongoing responsibility calls for a different kind of instruction than a single question does. Her request should give Claude enough understanding to judge three things on its own: when to step in, when the recap is finished, and how to make a decision while she is unavailable. Once Claude reports back in the thread, she checks the recap before sending it on.